**Q: My agent halted after an error in a session with async tools (Claude Managed Agents). Can I take it that everything it started is shut down as well?**

No. In async tools (beta), that halt is called a "stop." A stop halts the agent and usually leaves its scripts open. Scripts are the short programs that the agent writes to call its tools, and Anthropic's servers run them. A script counts as open until the server ends it, or until its code has completed and all of its calls have results.

Many errors cause a stop, and so do the budget and a refusal. After any of them, don't assume that the agent's scripts have ended.